A prompt that names each unwanted behavior one by one is often longer than Claude Fable 5 needs. For most behaviors, a few sentences stating what you want will steer the model without that enumeration. The reason is the improved instruction following in Claude Fable 5. The claim covers most behaviors rather than all of them.